**`@beta_tool` and `@beta_async_tool` in the Anthropic Python SDK**

`@beta_tool` is a decorator that turns a Python function into a tool, meaning a function Claude can ask to have called. It is imported from `anthropic` and works on any Python function. Its counterpart for the async client is `@beta_async_tool`, which goes on a function declared with `async def`.

```python
from anthropic import beta_tool

@beta_tool
def sum(left: int, right: int) -> str:
    """Adds two integers together.
    Args:
        left (int): The first integer to add.
        right (int): The second integer to add.
    Returns:
        int: The sum of left and right integers.
    """

    return str(left + right)
```